Deltas is a view within the Events tab of the Inspector, the side panel of the Claude Console session viewer for Claude Managed Agents (beta). It shows a message's event deltas and exists only for a message that streamed while the page was open. The Events tab around it lists every raw event on the current thread in the order the server sent them, and selecting one displays its JSON. Developers and Admins are the roles with access to the viewer.